**Artifacts in Claude Code**

An artifact is a web page that Claude Code publishes out of a working session. The page is live and interactive, and it is hosted at a private URL on claude.ai. You view it in a browser rather than in the terminal. While the session keeps going, the artifact updates in place, so the page you already have open reflects the work as it progresses. Artifacts are offered on the Pro, Max, Ultra, Team, and Enterprise plans, subject to further availability requirements.